**When bubblewrap cannot start Claude Code's sandbox on Ubuntu**

Ubuntu's AppArmor restriction on user namespaces can prevent bubblewrap from starting the Claude Code sandbox on Linux. A user in that situation is told which restriction is responsible and how it can be lifted. Since Claude Code 2.1.310, this explanation shows up in two places: the warning about the sandbox at startup and the `/sandbox` command.